The table of contents in `FDA-Clinical-Protocol-Template.md`, the protocol template of the clinical-trial-protocol skill in Anthropic's anthropics/healthcare repository, opens with an unnumbered Statement of Compliance. The first nine numbered sections follow in this order: 1 Protocol Summary, 2 Introduction, 3 Objectives and Endpoints, 4 Study Design, 5 Study Population, 6 Study Intervention, 7 Study Intervention Discontinuation and Participant Discontinuation/Withdrawal, 8 Study Assessments and Procedures, and 9 Statistical Considerations.